An open-source command-line utility prints a comparison grid of AI tools so that developers can filter by property. A contributor adding the row for Claude's sandboxed script runner guesses "yes" under the column for keeping no data after a call, reasoning that a sandbox is temporary.

The correct entry is "no." The feature is the code execution tool on Claude Platform, and its status for zero data retention (ZDR) is "Not eligible." That status applies to `/v1/messages` requests with the `code_execution` tool, declared like this:

```json
{"type": "code_execution_20250825", "name": "code_execution"}
```

Container data, meaning execution artifacts, uploaded files and outputs, is retained for up to 30 days. Files that the tool creates in the Files API last until deleted. Any workload that the grid filters for ZDR therefore cannot rely on this tool.